**Rootless podman fails with a permission error under srt on Linux, and so does my build script's `unshare -r`. How do I get them working?**

Anthropic Sandbox Runtime (`srt`) blocks new user namespaces by default, so programs that sandbox themselves that way fail with `EPERM`, for example `unshare: unshare failed: Operation not permitted`. The affected programs include Chromium's and Electron's namespace sandbox, rootless podman and buildah, a nested bubblewrap or `srt`, and `unshare -r` in a build script. A root caller's command also loses `unshare -m`, `nsenter` and `ip netns exec`. The cure is `allowNestedUserNamespaces: true`, which can be given for a single command in the configuration passed to `wrapWithSandbox`. The price is that `denyWrite` and the mandatory denies must be treated as not holding against any command run under it.